An identity administrator at a defense-software vendor has handed hardware keys to the testers who will use Claude for red-team work. The vault admins, cloud roles, and the virtual desktop still rely on push prompts, and she considers the job done.

Red Team Access in Anthropic's Cyber Verification Program requires phishing-resistant multi-factor authentication (a FIDO2/WebAuthn security key, passkey, or smartcard/PIV) from the time of access, protecting:

- accounts that can sign in to the Granted Workspace, the workspace the grant covers, or hold its credentials
- Approved Users' accounts at the company's identity provider
- AWS, Google Cloud, or Azure identities that can call the model
- administrative access to anything that issues or stores model credentials
- any virtual desktop or enclave used to meet the requirements

Push approvals do not qualify, and email magic-link sign-in must be disabled.